Linear Agent is where Claude is used in Linear, the product development system for engineering, product, and design teams. Linear's Claude Marketplace listing states that with Claude in Linear Agent, teams can build using context drawn from four places: their issues, their projects, their documents, and their connected tools.